**Stdio setup vs. HTTP setup for the Managed Agents MCP server quickstart: same end state?**

Both paths finish in the same place. In the MCP server (TypeScript) × Claude Managed Agents quickstart from anthropics/claude-quickstarts, the stdio path (for Claude Desktop and Claude Code) and the HTTP path (for claude.ai) each end with the same `send_message → wait_for_idle` loop and relay-mode Project instructions. In that loop, Claude calls the `send_message` tool to pass a message to the agent's session, then calls `wait_for_idle`, which streams until the session is idle so the agent's reply can come back to the user.